**Q: I've built a few of these integrations, and my assumption is that an attendee joining and a host starting need their fields handled by role. Does the Zoom plugin's Electron guidance agree?**

It does. The partner-built Zoom plugin, published in Anthropic's knowledge-work-plugins GitHub repository, includes a Join Meeting Pattern example for the Electron Meeting SDK. Among its operational checks is "Normalize role-specific fields for attendee vs host start flows." The example lists a single step for the join/start meeting API call via the meeting service, but it distinguishes the attendee flow from the host start flow and says to normalize the fields that are specific to each role.